Version 19.9903.0 of Claude Desktop is the starting point for two inference providers that Anthropic announced on December 10, 2026. An organization can choose either one if it runs Claude Desktop on third-party (3P), meaning that its model inference is routed through a provider it configures. One of the providers is Claude Platform on AWS, and the other is Claude Models on Google Cloud (Anthropic managed).